**`IZoomVideoSDKUser` methods (Zoom Video SDK for Linux)**

`IZoomVideoSDKUser` represents one user in a session. The singleton-hierarchy guide in the partner-built Zoom plugin (anthropics/knowledge-work-plugins) lists `getUserName()`, `getUserGuid()`, `isHost()` and `isManager()` for user information, and `getAudioStatus()`, which returns an `IZoomVideoSDKAudioStatus*`. Two further methods, `GetVideoPipe()` and `GetSharePipe()`, both return an `IZoomVideoSDKRawDataPipe*`, the Level 4 object of the SDK hierarchy used to subscribe to raw data.

```cpp
const char* getUserName();
const char* getUserGuid();
bool isHost();
bool isManager();

IZoomVideoSDKRawDataPipe* GetVideoPipe();  // Level 4
IZoomVideoSDKAudioStatus* getAudioStatus();
IZoomVideoSDKRawDataPipe* GetSharePipe();  // Level 4
```